# How to review a pull request with Claude Code

Claude Code is Anthropic's coding agent. It is built into Claude Desktop and also runs in the terminal and in supported IDEs. Its `/pr` command loads a pull request (PR) so that you can review or summarize it, which helps most when the change touches a part of the codebase that you don't know well.

**Step 1: Authenticate the GitHub CLI.** An authenticated GitHub CLI is the prerequisite for this workflow. You run the login command once:

```
gh auth login
```

**Step 2: Load the PR and ask a question.** Type `/pr`, add the URL of the pull request, and follow it with whatever you want to know:

```
> /pr https://github.com/example/api/pull/4471
> is the error handling solid?
```

**Step 3: Let Claude Code collect the material.** It fetches three things: the diff, the review comments and the CI status. It then reads the changed files in their full repository context, so its answer draws on the surrounding code as well as the modified lines.

**Step 4: Choose the output.** With the PR loaded, Claude Code can do any of four jobs:

- produce a focused review
- draft review comments
- verify a specific concern
- summarize the pull request

The error-handling question in step 2 is an example of verifying a specific concern. If you only need to learn what the change does before reading it yourself, ask for a summary. If you are the assigned reviewer, ask for a focused review or for draft comments.